**Comparison: names and text that Claude Code emits, before and after 2.1.311 and 2.1.312**

Several changes in these Claude Code versions altered what a label, an identifier or an output stream says. The table sets the earlier form beside the new one.

| Item | Version | Before | After |
|---|---|---|---|
| The 5-hour window in usage limit messages | 2.1.312 | "session limit" | "5-hour limit" |
| OpenTelemetry `mcp_server.name` for fixed-URL remote MCP servers declared by plugins from the official Anthropic marketplace | 2.1.312 | `custom` | The server's real name |
| OpenTelemetry event `claude_code.safety_event` | 2.1.312 | Sent | No longer sent |
| `[1m]` suffix and its label, on models where the suffix has no effect | 2.1.311 | Shown in model names and IDs | Dropped |

The model name row comes with a compatibility condition. Although names and IDs dropped `[1m]` on the affected models, Claude Code still accepts the suffix.

Structured output changed in a similarly limited way. In 2.1.311, `--output-format json` and `stream-json` began writing three kinds of character inside strings as `\uXXXX` escapes: DEL, C1 control characters and Unicode format characters. The values obtained after parsing stayed the same.

The usage limit wording also reached the VS Code extension in 2.1.312. It says "5-hour limit" and gives the reset as a clock time, for example "Resets at 3:10 PM".